A volunteer who makes flyers for a neighborhood garden pays nothing for Claude and assumes that the design features are reserved for paying customers. Anthropic's changelog entry of December 14, 2026, titled "Claude Design is now built into Claude", says otherwise. It lists six plans on which Claude Design is available: Free, Pro, Max, Ultra, Team, and Enterprise. The Free plan is on that list, so the volunteer can use Claude Design without changing plans. Because Claude Design now works inside Claude, he can start the flyer in any chat, in Claude Code, or from the Artifacts page.